With two modules left to convert, the agent updating a ferry operator's timetable code has stopped working: it ran into its spending ceiling. The developer wants it to continue where it left off and is searching for a resume command. In Claude Managed Agents, this pause is called `budget_reached`, and an accepted update to the session's budget is what resumes the paused work. The new cap has to be greater than the list cost consumed so far. This cURL request moves the cap to $40.00, written in cents as `"4000"`:

```bash
curl -X POST https://api.anthropic.com/v1/sessions/$SESSION_ID \
  -H "Content-Type: application/json" \
  -H "x-api-key: $ANTHROPIC_API_KEY" \
  -H "anthropic-version: 2026-10-21" \
  -H "anthropic-beta: managed-agents-2026-04-01" \
  -d '{ "budget": { "type": "limit", "max_list_cost": { "amount": "4000", "currency": "USD" } } }'
```